A freelance web developer is adding customer chat to a furniture shop's site. He has placed the vendor script on the page and wonders whether he can start controlling the chat on the very next line.

For Zoom Contact Center's Web Campaign SDK, he should wait first, according to the Zoom plugin, a partner-built Claude plugin in Anthropic's knowledge-work-plugins repository. Its reference "Web Lifecycle and Event Model" sets out four steps:

1. Load the script with an API key.
2. Wait for the `zoomCampaignSdk:ready` event.
3. Call methods: `open`, `close`, `show`, `hide` or `endChat`.
4. Subscribe to, and unsubscribe from, SDK events.

Loading the script and the SDK being ready are separate steps in this sequence, and method calls come after the second one. He arranges his code so that nothing calls a method until `zoomCampaignSdk:ready` has arrived.